A furniture manufacturer has a parent organization for the group and another organization where the factory teams keep their Claude projects. An engineer writing a script to label those projects by plant borrows the group-level credential and gets `404` on everything. With a second credential, the response changes to `403`, with no code explaining why.

Each failure points to a different key problem in project tags, a beta Admin API feature. An Admin API key for a parent organization can make every request return `404`, so the key has to come from the organization that holds the projects. A `403` error with no error code means that the key lacks the scope that the request needs. The engineer needs a key from the factory teams' organization that has that scope, sent along with the beta header `ce-project-tags-2026-10-09`.